# True or false: five claims about Compliance API projects and deletes

Test yourself on the Claude Compliance API endpoints for Claude Enterprise chats, files and projects.

**1. Project attachments page with `first_id` and `last_id`.**
False. Chats use those cursors. For `GET https://api.anthropic.com/v1/compliance/apps/projects/{project_id}/attachments`, sent with `x-api-key: $ANTHROPIC_COMPLIANCE_ACCESS_KEY` and `anthropic-version: 2026-10-21`, you copy `next_page` into the `page` parameter and repeat until `has_more` is `false`.

**2. A `chats_count` of 5,000 on a project in the new projects experience may be lower than the real total.**
True. Such a project holds remote sessions, in which Claude runs the work, instead of chats. Its `chats_count` tallies those sessions up to a ceiling of 5,000.

**3. Chat files and project files need different delete endpoints.**
False. Delete file handles both. The remaining three are Delete chat, Delete project, and Delete project document, which removes one project document by ID.

**4. A mistaken delete can be undone shortly afterward.**
False. There is no recovery window, and every successful delete is permanent. The opposite assumption is also unsafe, because related content sometimes remains after a delete.

**5. The body of a delete response is worth reading.**
True. This request, which needs a Compliance Access Key with the `delete:compliance_user_data` scope, irreversibly deletes a chat:

```bash
curl --fail-with-body -sS -X DELETE \
  "https://api.anthropic.com/v1/compliance/apps/chats/claude_chat_01H5CWunD7RpVJ5bHa8RCkja" \
  -H "x-api-key: $ANTHROPIC_COMPLIANCE_ACCESS_KEY" \
  -H "anthropic-version: 2026-10-21"
```

On success it returns a short confirmation:

```json
{
  "id": "claude_chat_01H5CWunD7RpVJ5bHa8RCkja",
  "type": "claude_chat_deleted"
}
```

Count the delete as confirmed only after checking `type`. For the other three delete endpoints, keep the method and headers and swap the URL; each of them likewise answers with an `id` and a `type`.